**Where a failed or stopped session appears**

A Claude Code background session that failed or was stopped is listed beside the ones that finished, all under `Completed` in agent view (`claude agents`, research preview). One whose open pull request has failing checks or is awaiting review shows up under `Ready for review`. These placements differ from a session's state, since groups and states don't correspond one-to-one. For ordering, `Working` and `Completed` come below `Ready for review` and `Needs input`.